Users choosing among models on a third-party (3P) Claude Desktop deployment can read a description of each one when the deployment discovers its models from a gateway. The text comes from the gateway itself and appears in the model picker. Claude Desktop added these gateway-supplied descriptions in v1.49585.0, released on 2026-09-08.